**I run a small newsletter on Kit. Am I right that the Kit MCP only lets Claude read my stats and can't actually change anything?**

No, it can act as well as read. The Kit MCP connects Claude directly to your Kit account, and Kit's listing describes two halves of the workflow. First you ask questions about your audience, your subscribers, your broadcasts and their performance. Then you can take action immediately in the same place: tagging subscribers, managing segments, drafting and scheduling broadcasts, and enrolling contacts in sequences are the examples the listing gives, adding "and more."